**Reading one membership record in the Claude API**

The organization section of the Claude API includes an endpoint named Get Workspace Member. It retrieves the record that describes one user's membership in one Workspace. A request names exactly one Workspace and one user, and the answer covers that pairing.

The endpoint is a GET request to the host `https://api.anthropic.com`:

```
GET /v1/organizations/workspaces/{workspace_id}/members/{user_id}
```

Read from left to right, the path narrows the scope. It begins at `organizations`, moves to `workspaces`, selects one Workspace, enters that Workspace's `members`, and selects one user. The two placeholders in braces are path parameters, meaning values written directly into the URL. Both are strings:

- `workspace_id` is the ID of the Workspace.
- `user_id` is the ID of the User.

The return value is a `WorkspaceMember` object. Anthropic's example of a 200 response shows four fields in it: `type`, `user_id`, `workspace_id` and `workspace_role`. Two of these share their names with the path parameters and identify which user and which Workspace the record concerns. The `type` field labels the kind of object, and `workspace_role` gives the role that the user holds in that Workspace.

A developer who already has both IDs and wants the membership details for that pairing can get them with a single call to Get Workspace Member.